**Planning note: what users experience when Claude or Claude Console changes identity providers**

This note is for the person running the switch in an organization that already has single sign-on (SSO): an Owner or Primary Owner on a Claude Team or Enterprise plan, or an Admin on Claude Console. The identity provider (IdP) is the service that users authenticate through.

**Before the switch.** Users will be signed out temporarily, so tell them ahead of time and pick a low-disruption period. A notice could read:

> We are changing our sign-in provider for Claude on Saturday morning. You will be signed out during the change. Until we announce that SSO is required again, you can sign in with an email link.

**While SCIM is being detached.** In organizations that use SCIM, the IdP's directory sync, the provisioning mode is set to "Invite only" early in the migration. Users keep their place in the organization, and SCIM events stop applying to them.

**When the old connection is deleted.** This is the moment of sign-out, and it can't be undone. It reaches everyone with an email address on the verified domains. To keep people from being blocked from signing in until the change takes effect, turn off "Require SSO for Claude" and "Require SSO for Console" first if they are on.

**After the new IdP is connected.** Email link sign-in continues to work while Require SSO is off, and the setting does not come back by itself. If the organization required SSO before, test the new connection and then switch the requirement on again.